**I read the MCP File Uploads charter back in the spring of 2026 and it covered uploads only. Has that changed?**

It has. The initial charter of the Model Context Protocol (MCP) File Uploads Working Group was dated 2026-04-23, and on 2026-10-21 file downloads were added to the group's scope as a secondary item. That addition concerns how a tool returns a file that is too large for a JSON-RPC message or that needs authorization to fetch. Uploads kept priority after the change. Delivery of small files from server to client is out of scope, because Resources and `BlobResourceContents` already handle it.